**Fresh settings, same memory: which Claude Tag action?**

Starting over on a Slack channel's settings while Claude holds on to the channel's sessions and memory calls for a channel reset. The answer changes when a channel that used Claude is being retired, or when its sessions or memory have no further use: those two cases call for channel removal. Choose with care, since a removal is irreversible. Both are Claude Tag operations, and the Claude Tag API is a beta feature that only Claude Enterprise organizations can use.